**Q: My org blocks third-party GitHub apps, so I take it Claude Code Action is off the table since it depends on the official Claude app?**

It is still available to you. Claude Code Action can run with a custom GitHub App that you create yourself instead of the official Claude app, and doing so gives you complete control over permissions and access.

The action's setup guide names three situations in which you may want a custom app:

- You need more restrictive permissions than the official app has.
- Organization policies prevent installing third-party apps, which is your case.
- You are using AWS Bedrock or Google Vertex AI.

The recommended way to create the app is the pre-configured app manifest, and a manual setup is also possible.